**Getting a fresh MCP tunnel token from the shell**

An existing integration can obtain a new MCP tunnel token with a POST request that needs no body. It sends `anthropic-version: 2026-10-21`, the beta header `mcp-tunnels-2026-05-19`, and a bearer `Authorization` header:

```bash
curl https://api.anthropic.com/v1/organizations/tunnels/$TUNNEL_ID/rotate_token \
    -X POST \
    -H 'anthropic-version: 2026-10-21' \
    -H 'anthropic-beta: mcp-tunnels-2026-05-19' \
    -H "Authorization: Bearer $ANTHROPIC_API_KEY"
```

This curl command targets the Claude Admin API's Rotate Tunnel Token endpoint. Because `/v1/tunnels` on the Claude API supersedes it, the endpoint is deprecated and will be removed once a migration window ends.